**Q: Can I keep Claude Code's sandboxed commands away from AWS credentials, SSH keys and the GitHub token in a developer's environment?**

Yes, with `sandbox.credentials` entries whose `mode` is `deny`:

```json
{
  "sandbox": {
    "enabled": true,
    "credentials": {
      "files": [
        { "path": "~/.aws/credentials", "mode": "deny" },
        { "path": "~/.ssh", "mode": "deny" }
      ],
      "envVars": [{ "name": "GITHUB_TOKEN", "mode": "deny" }]
    }
  }
}
```

The two lists act differently. For each path in `files`, the Bash sandbox blocks reads. For each variable in `envVars`, Claude Code strips it from the environment that it starts sandboxed commands with.

Denying `~/.ssh` has a side effect: git over SSH can fail in sandboxed commands. Try the policy on a test computer first if your teams use git that way.